**Q: Can I sort a Claude Tag API list oldest first and set `limit=500` to grab everything in one call?**

Neither works. Every list in the Claude Tag API, a beta for Claude Enterprise organizations, comes back newest first by `created_at`, and no other order is offered. If you need a different order, sort the results in your own code after fetching them.

The `limit` parameter (`Limit` in the C# and Go SDKs) sets the page size. Its default is 20, and it accepts 1 through 100. Any value outside that range, including 500 or 0, returns `400` on every list. To get more than one page, pass the response's `next_page` cursor as `page` on the next request.